Kwame runs operations for a small sales-coaching startup. Their Zoom call analyzer works for a while, then drops mid-call for no visible reason and never comes back until someone restarts it.

The RTMS 5-Minute Preflight Runbook, found in the partner-built Zoom plugin of anthropics/knowledge-work-plugins, lists three connection checks for Zoom RTMS, which it describes as backend-first media ingestion. An integration should track one active connection per stream or session reference. It should handle heartbeat ping/pong per protocol. And it should implement a reconnection strategy explicitly. On the second point the runbook is blunt: "No heartbeat handling means unexpected disconnects."

Kwame's engineers should first confirm that the service handles the heartbeat, then add deliberate reconnection logic, and keep a record ensuring that each stream or session has only one active connection.